**Is the `model` update on a managed agent a merge or an overwrite?**

It's an overwrite. In Claude Managed Agents (beta), the agent's `model` field can carry `effort`, `speed`, and `inference_geo` alongside the model ID. Updating to a new model replaces that whole value, and each setting you omit is reset.

Retrieve the agent first, read its current settings, and resend the ones worth keeping. This Python example sends an effort level and an inference geo pin with the new ID:

```python
updated_agent = client.beta.agents.update(
    agent.id,
    version=agent.version,
    model={
        "id": "claude-opus-5-6",
        "effort": "medium",
        "inference_geo": "us",
    },
)
print(updated_agent.model)
```

Because this update omits `speed`, the agent runs at `"standard"` afterward.